Systems that previously required days of iteration were built in one pass, according to early testers of Claude Fable 5. That result reflects better first-shot correctness than Claude Opus 4.8 on problems that are complex and well specified. A related gain concerns duration: multiday runs aimed at a goal get finished, with strong retention of instructions along the way. This second improvement of Claude Fable 5 over Claude Opus 4.8 is called long-horizon autonomy.